A Ruby tabletop-game narrator logs its beta conversation for debugging. The logger loops over every message and prints two optional settings, relying on a blank value when they aren't set. After the upgrade it dies on the first player turn with an undefined-method error.

In v2 of the Claude API Ruby SDK (API version `2026-10-21`), beta messages have one class per role, and only `BetaSystemMessageParam`, under `Anthropic::Beta`, has `clear_at` and `output_config`. On a user or assistant message these methods used to return `nil`. They now raise a `NoMethodError`. The logger should read them on system messages only:

```ruby
if message.is_a?(Anthropic::Beta::BetaSystemMessageParam)
  puts message.clear_at
  puts message.output_config
end
```